**Questions and Answers: Using Claude's Grant Chart Through a Funding Season**

When a researcher asks Claude in a Claude.ai chat to show the tradeoffs among funders, Claude plots the grants as dots on one chart. These questions cover what to do once that chart exists.

*Which number on the chart is the realistic one?*
The expected-value card, shown at the top, is the single figure that accounts for realism. Compare it with the raw total. The difference between them indicates how much of your list is made up of lottery tickets.

*Can I start writing an application based on a dot's success rate?*
Confirm the dot on the program's page first. If you ran the chart with no spreadsheet attached, Claude filled in the numbers. Its success rates are then approximately right for the major federal mechanisms, but shakier for foundations that do not publish such figures.

*How do the deadlines become a plan?*
Ask for a schedule, for instance one covering the grants due within the next 90 days. Claude takes each submission date from the chart, works backward to a start date, and lays the result out week by week.

*What if I want the chart again months from now?*
Choose Save as Artifact. The chart then serves as a working surface for the season: you submit a grant, let Claude know, and have the chart redrawn to match the new landscape.